An attorney reading a citation check can see its coverage from a set of counts: citations checked out of the total, those that could not be retrieved and need manual verification, those confirmed, those flagged as potential miscitations, and those flagged as misgrounded, meaning the cite exists but doesn't support the proposition. The total is known because all rules, cases, statutes, local orders and record cites are extracted and counted before any is checked, and then every one is checked rather than a sample. This two-pass procedure is part of privilege-log-review, a skill in Anthropic's claude-for-legal litigation-legal plugin.